An engineering manager notices that several developers say they are curious about Claude Code, yet none of them has made a first attempt. She wonders whether the answer is to circulate more documentation.

According to the Claude Code champion kit, the most common reason adoption stalls is not knowing where to start. Documentation can describe what is possible, but people move from curiosity to a first attempt when they see an example from a trusted colleague, drawn from the same codebase, the same workflows and the same constraints. The manager's better move is to find the engineer already using Claude Code well and encourage that person to act as a champion by making their experience visible. Once that colleague shows real prompts on the team's own code, the others have a starting point.